Players of an indie strategy game can upload a mod and ask an agent to check its files. The upload form has two steps: pick the archive, then describe the problem. The developer is deciding at which step the backend should create the agent's session, and she assumes the workspace won't start spinning up until a message is sent anyway.

Claude Managed Agents (beta) starts earlier than that. A session references an agent and an environment, and the environment's sandbox begins provisioning as soon as the session is created, before any event arrives. As a result, the first tool call does not wait on the sandbox. She can create the session at step one without `initial_events`, which registers it and starts no agent work, then send a `user.message` event once the player submits the description.